When contracted rates differ by region, a Claude apps gateway operator defines a separately named upstream for every region in `gateway.yaml` and gives each of those upstreams its own rate row. The reason is scope: a single row swaps out list price for just one model on just one upstream, identified by copying a value of `upstreams[].name` into the row's `upstream` field. Such rows are the entries of `pricing.overrides`.